**The refusal rule for risky async tool calls**

The refusal rule for Claude API applications with async tools says to reject a risky call, such as a refund or deploy, until the application's own records show that the required approval or check passed. Where those records come from matters as much as consulting them. They must be filled by the approver or by the checking system itself. Anything that Claude sends is not a valid input to them, and neither is text that a tool passes on.